**Web search in the Claude Science desktop app**

Anthropic's web search service runs the web search queries that the Claude Science desktop app sends. It does so through a third-party search provider, which is listed among Anthropic's subprocessors at anthropic.com/subprocessors. Like the app's other traffic to Anthropic, the queries are sent over TLS and signed in with the member's Claude account.